**Telling Terraform that a write-only OAuth secret has changed**

Terraform never stores write-only values, so it needs a separate signal to resend one. For OAuth credentials in `anthropic_beta_vault_credential`, the Anthropic Terraform provider uses a number as that signal. Any number works, the API never receives it, and a change to it delivers the paired secret to the API without replacing the resource. Under `auth.mcp_oauth` there are three such numbers: `access_token_wo_version` for the access token, `refresh_token_wo_version` for the refresh token and `client_secret_wo_version` for the client secret.

```terraform
# Inside auth.mcp_oauth.refresh
refresh_token_wo         = "new_example_refresh_token"
refresh_token_wo_version = 7 # any number that differs from the previous one
```